**Model reply records in self-hosted Claude Managed Agents**

A model reply record is an entry that the self-hosted Claude Managed Agents server keeps for each reply from the model. An administrator can use it to find the session and the people behind a reply. The default retention is 45 days, and the record remains even after you delete the session. It contains no conversation content. It holds IDs and, when single sign-on is in use, people's identifiers, which can be email addresses.